**Q: Hi! I've been assigned our Claude Enterprise Frontier Safeguards bucket on Google Cloud Storage. They gave me `roles/storage.admin` on the project. That covers a bucket, right?**

That role alone falls short. For customer-owned storage with Enterprise Frontier Safeguards (in beta), you need either Project Owner on the Google Cloud project or all four of these roles:

- `roles/storage.admin`
- `roles/cloudkms.admin`
- `roles/iam.roleAdmin`
- `roles/serviceusage.serviceUsageAdmin`

You hold one, so ask for the other three. Install Terraform 1.9 or later and the Google Cloud CLI as well. Check the project itself too: it must have no automation that removes custom roles, grants, or buckets. Changing organization policies is separate and takes `roles/orgpolicy.policyAdmin` on the Google Cloud organization.